**Test-driving a sample without installing it**

Marcus, a QA engineer, is wary of adding things to his setup that he might drop by tomorrow. He wants to spend one afternoon with the context forecast that Anthropic's `token-weather` sample draws above the Claude Code prompt, and then decide.

The `--plugin-dir` option suits a trial like this. `token-weather` is a mod, a plugin that changes how Claude Code looks and behaves. Marcus clones the `anthropics/claude-code-playground` repository from GitHub, then loads the mod's directory, `claude-code/mods/token-weather` in the clone, with `--plugin-dir`. That loads it for one session. Afterward he can check which mods the session loaded to confirm that it worked.

A short trial still carries full access: the sample runs with his permissions. Running `claude plugin validate` on the directory first lists its event handlers and calls without running it. Samples are shared without support.